While building the internal help portal for a farming cooperative, a developer reaches two entries she can't assign: one for checking employees' Claude prompts before they are answered, one for pulling Claude history later. The portal needs an owning team for each, and she isn't sure whether these are tools for everyday users.

The first entry is Inference hooks, and the second is the Compliance API. Both serve security, legal, and compliance teams at Claude Enterprise organizations, so both entries route to those teams. Inference hooks allow or deny governed requests inline, before inference; the Compliance API retrieves records afterward for audit and export.

Developers still have a part: they build the AI security server, the HTTPS service that returns verdicts. Configuring Inference hooks needs the `organization:manage` permission, held only by the Owner and Primary owner roles. Claude Platform organizations (API access through the Platform) are out of scope for Inference hooks.